**Could automatic retries create my message batch twice?**

*I know the Anthropic Rust SDK retries on timeouts and 5xx errors. That worries me for `client.messages().batches().create()`. If the call times out, will the SDK resend it and leave me with two batches?*

The SDK guards against that with a narrower rule. For some create methods, `client.messages().batches().create()` among them, the Anthropic Rust SDK (beta) retries in just two situations: after a 429 Too Many Requests response, or when it can't connect. The purpose is to avoid creating duplicate resources.

So the broader default list, which also covers timeouts, 408 Request Timeout, 409 Conflict and 5xx server errors, doesn't apply in full to these methods. A timeout or a 5xx on batch creation isn't one of the two retry triggers, and the failed call returns a `CallError` for your code to handle.